Priya maintains a small library's catalogue service in Python and wants Claude to be able to look up records. Her first attempt was a folder of hand-written JSON descriptions, one for each function, and they drift out of date whenever she changes an argument.

The official MCP Python SDK removes that chore. It builds MCP servers, which are programs that offer tools (functions described by a JSON schema) for Claude to use. Priya writes ordinary Python functions and marks each one with the `@mcp.tool` decorator. The SDK generates the JSON schema automatically from the function signature, so she has no separate schema to write. It also keeps the server's boilerplate code minimal and handles type validation and error handling. Her part is to give each parameter a type hint and a description through `Field`, imported from pydantic.